**Q: A colleague told me that chat and Cowork aren't separate areas in Claude anymore. Is that right?**

Your colleague is right, as far as web and desktop go. With the Claude Cowork update of July 7, 2026, chat and Cowork share one home on those two surfaces. Cowork is the part of Claude where you hand over a task for Claude to carry out across your connected tools. The same update placed your projects and artifacts together across both chat and Cowork. Anthropic summed up the change by saying that "Delegating is now as easy as asking."